Linked billing, the Claude API beta feature that lets customers pay for usage through their own Claude organization, normally lets a developer choose on each request whether the developer or the customer pays. One condition removes the first option. If Anthropic has limited the developer's organization to billing customers, that developer can't pay for requests itself.